**Q: With the Eddie AI plugin, do I upload my video files straight into the Claude chat?**

No. The Eddie AI listing in the Claude marketplace describes a different route: the footage goes to Eddie, and Claude gets a link to it. The steps are:

1. Upload your footage to Eddie.
2. Give Claude the project link.
3. Ask Claude for what you need, such as "Find every answer about pricing."

From there, Claude reads the transcripts and checks the shots, while Eddie builds the edit. What you hand to Claude is the link to the Eddie project that holds your uploaded footage.